# Checklist: porting a Resumable Messages client from the Claude API to Amazon Bedrock

A client that already resumes interrupted turns on the Claude API needs these checks before it runs on Amazon Bedrock. Resumable Messages is the beta feature involved. A stopped response can return a resumption token, and a follow-up request sends that token to continue the turn.

1. **Confirm availability.** The beta covers Amazon Bedrock and Amazon Bedrock `bedrock-runtime`, but neither one in AWS GovCloud. The other beta platforms are the Claude API, Claude Platform on AWS, Microsoft Foundry, and Claude Models on Google Cloud in its Anthropic managed and Google managed forms.
2. **Keep sending the beta header.** Cloud platform requests need `resumption-2026-10-08` too.
3. **Pick the right API.** On `bedrock-runtime`, call InvokeModel, streaming or not. Converse doesn't work with Resumable Messages.
4. **Look for batch work.** On `bedrock-mantle` and `bedrock-runtime`, a request inside an Amazon Bedrock batch inference job receives no resumption token and can't submit one.
5. **Remove any reliance on message threads.** Both Bedrock variants lack them, whether Resumable Messages is on or off.
6. **Remap token ownership.** On the Claude API, a token is usable only by the organization and workspace that received it. On `bedrock-mantle` and `bedrock-runtime`, the AWS account fills both roles. A token of the `available_on_other_model` kind is additionally tied to its platform.
7. **Recheck sizes.** The token gets larger as the incomplete block gets larger, and it counts toward the platform's own request size limit. Keep it out of size-limited database columns and headers.